Claude Platform on AWS serves the Claude API (`/v1/{endpoint}`), so request and response shapes match the first-party Claude API. When you migrate an integration, three things change: the base URL, the authentication method, and the `anthropic-workspace-id` header on inference and resource requests. The Anthropic SDK offers a separate client class for this platform, in beta. Some platform features differ from the first-party API.